**Q: We run on GKE and GitHub Actions. Which key setting should our Claude Workload Identity Federation issuers use, and what does Anthropic do with it?**

Use `discovery`, the default value of `jwks.type`. It fits identity providers that serve a standard OIDC discovery document on the public internet, which most managed providers support, including EKS, GKE, Cloud Run, GitHub Actions and Entra ID.

```json
{ "type": "discovery", "discovery_base": "https://..." }
```

Anthropic fetches `<discovery_base or issuer_url>/.well-known/openid-configuration`, reads `jwks_uri` from that document, and downloads the JWKS (the public keys that verify your JWTs) from that address. The `discovery_base` field is optional. Set it when the discovery URL differs from `issuer_url`, and otherwise Anthropic builds the path from `issuer_url`.